**The 'Add Test Case' button in the Anthropic Evaluation tool**

'Add Test Case' is the button that created multiple test cases in the Anthropic Evaluation tool, according to a reference answer in the evaluation set of the Claude Cookbook guide "Retrieval augmented generation" (July 2, 2024). The procedure had two parts: clicking the button and filling in values for the variables in the prompt. A reference answer is the expected response against which the guide grades generated answers, and this one reflects the tool as described in that July 2024 question set.